# Flashcards: signing in with Claude (beta)

Cover each answer and recall it before reading on.

**Card 1. Which scope yields the ID token?**
`openid`. The ID token identifies the person who signed in.

**Card 2. What do `email` and `profile` add, and what do they depend on?**
`email` puts the person's email address in the ID token, and `profile` puts their name there. Each one needs `openid` in the same request.

**Card 3. Among `scope`, `nonce`, and `request_uri`, which is required?**
`scope`, which holds one or more sign-in scopes, such as `openid email`. `nonce` is recommended, and `request_uri` is sent only after a pushed authorization request, carrying the value that the pushed authorization request endpoint returned.

**Card 4. How long may a `nonce` be, and what duty comes with it?**
It is a random value of up to 512 characters. `auth.claude.com` returns it in the ID token, and an app that sends one must check it.

**Card 5. A request with only sign-in scopes and no `connection_type` needs no organization. Can the app still admit only members of yours?**
Yes. The app's **Who can link** setting can limit sign-in to members of your organization.

**Card 6. Which client authentication methods are listed for the token endpoint?**
For `https://auth.claude.com/v1/oauth/token`, the discovery document's `token_endpoint_auth_methods_supported` field gives `private_key_jwt`, `client_secret_post`, and `none`.

**Card 7. Which twelve signing algorithms are listed for that authentication?**
They fall into four groups of three: `ES256`, `ES384`, `ES512`; `PS256`, `PS384`, `PS512`; `RS256`, `RS384`, `RS512`; and `ML-DSA-44`, `ML-DSA-65`, `ML-DSA-87`.